CREparser Deal Review, a connector in the Claude marketplace that reviews commercial real estate deal documents, ends its workflow with two steps taken by the user. First, the user approves or flags each item in the review. Then the user exports the result, and the listing gives three export options: a PDF report, a spreadsheet or the highlighted source.